Analysts at Rafael's research firm like the interactive cards in their answers and depend on looking things up online, but they find web pictures distracting. Rafael considered switching off interactive content altogether, which would take the cards away too.

Claude Desktop on third-party (3P) has a narrower control. In version 20.10192.0 or later, setting `mcpAppWidgetsEnabled` (**Interactive content**) to `true` turns on both ready-made cards and image search, the latter when the built-in `websearch` server's `provider` is `brave`. To turn off image search alone, he sets `image_search` to `"blocked"` in that entry's `toolPolicy`:

```json
{
  "managedMcpServers": [
    {
      "name": "Web search",
      "server": "websearch",
      "provider": "brave",
      "headersHelper": "/opt/org/bin/brave-headers",
      "toolPolicy": { "web_search": "allow", "image_search": "blocked" }
    }
  ]
}
```

Web search keeps working. Adding `"WebSearch"` to `disabledBuiltinTools` would be the wrong move, because it blocks the built-in web search tool as well. The helper path shown is for macOS and Linux.